**`input_tokens` on my Managed Agents session looks far too small. Isn't it supposed to be everything the model read?**

It isn't. In the `usage` object of a Claude Managed Agents (beta) session, `input_tokens` covers just the uncached input, summed over all model calls in the session. Tokens read from the prompt cache are reported in `cache_read_input_tokens`. Cache-creation tokens live in `cache_creation`, split by cache lifetime:

```json
"input_tokens": 5000,
"output_tokens": 3200,
"cache_read_input_tokens": 20000,
"cache_creation": {
  "ephemeral_5m_input_tokens": 2000,
  "ephemeral_1h_input_tokens": 0
}
```

Here 5,000 tokens were uncached while 20,000 came from the cache. `output_tokens` is the total output across the session's model calls.